**Q: Any downside to `IfNotPresent` for self-hosted Claude Managed Agents sandbox images on Kubernetes? We sometimes rebuild and push over the same tag.**

That habit is exactly the downside. With `image.pullPolicy` set to `IfNotPresent` in `cma-values.yaml`, nodes use images they already hold. If you push a new image under a tag that was used before, those nodes keep running the old image. Under this policy, never reuse a tag.

The setting's benefit is tolerance of registry outages. By default, sandboxes can't start while your image registry is down, and `IfNotPresent` lets them start from images already on the nodes:

```yaml
image:
  registry: us-docker.pkg.dev/my-project/cma
  pullPolicy: IfNotPresent
```

So either stop overwriting tags and take `IfNotPresent`, or stay on the default and accept that a registry outage blocks new sandboxes.